The `helm install mcp-tunnel` command puts the Claude Enterprise MCP tunnel stack into the `mcp-tunnel` namespace with your `values.yaml`, and a chained `kubectl` command then follows the rollout. Use the chart version and digest that you verified.

```bash
helm install mcp-tunnel \
  oci://us-docker.pkg.dev/anthropic-public-registry/charts/tunnel:<chart-version>@<chart-digest> \
  -n mcp-tunnel \
  -f values.yaml &&
  kubectl -n mcp-tunnel rollout status deployment/mcp-tunnel
```

The release name must keep `mcp-tunnel` in it. A script that supplies the digest should stop if the value is empty.